**What goes in each entry of the tool lists under web_fetch's `client_tool_results`, and does capitalisation matter?**

Each entry requires one field, `name`, a string giving the name of the tool. This holds for both the `only.tools` list and the `except.tools` list under `web_fetch.url_sources.client_tool_results` in the Anthropic Terraform provider's `anthropic_beta_agent` resource. Those lists choose which custom tools' results do or do not contribute URLs that web_fetch may fetch.

Capitalisation matters. The name is compared exactly, so upper and lower case letters are different, and an entry written as "Lookup" would not match a custom tool named "lookup". Copy each name exactly as the custom tool is named in the same `tools` array.